`onUserJoin` and `onUserLeave` head the user callbacks of `IZoomVideoSDKDelegate`, the C++ event interface in the Zoom Video SDK for Windows. Both receive an `IZoomVideoSDKUserHelper*` (the SDK's user management helper) and a list of users. `onUserHostChanged` also gets the helper, but with a single `IZoomVideoSDKUser*` in place of the list. `onUserManagerChanged` and `onUserNameChanged` receive a user pointer and nothing else. These signatures come from the Windows API reference in the partner-built Zoom plugin of Anthropic's knowledge-work-plugins repository.

```cpp
virtual void onUserJoin(IZoomVideoSDKUserHelper* pUserHelper,
                       IVideoSDKVector<IZoomVideoSDKUser*>* userList) = 0;
virtual void onUserLeave(IZoomVideoSDKUserHelper* pUserHelper,
                        IVideoSDKVector<IZoomVideoSDKUser*>* userList) = 0;
virtual void onUserHostChanged(IZoomVideoSDKUserHelper* pUserHelper,
                              IZoomVideoSDKUser* pUser) = 0;
virtual void onUserManagerChanged(IZoomVideoSDKUser* pUser) = 0;
virtual void onUserNameChanged(IZoomVideoSDKUser* pUser) = 0;
```